**Can someone inventory the contents of a customer-held EFS bucket for me?**

First week on this project. Our customer will host the Enterprise Frontier Safeguards (EFS) bucket, and I can't tell what lands in it or who can read it.

Three kinds of data go there:

- **Sealed Safety Data:** the encrypted storage for your prompts and instructions in that customer's traffic. Their team can't read it.
- **Transcripts:** readable copies of prompts and responses. Their team can read them.
- **Safety Cases:** also readable, and their team reviews them.

The two readable kinds show part of your prompt and instruction text. Separately, a customer who holds the bucket and also sends requests might infer text that you add to those requests, so keep secrets out of it.